Ravi hand-writes a JSON entry in `.mcp.json` for his team's remote analytics service, giving it only the web address. When he starts Claude Code the service is unavailable, and this message appears, with his server's name in place of `<name>`:

```
MCP server "<name>" has a "url" but no "type"; add "type": "http" (or "sse" / "ws") to this entry
```

An MCP server gives Claude Code access to a tool, database or API through the Model Context Protocol. Claude Code reads an entry with no `type` as a stdio server, the kind that runs as a local process. A JSON entry with a `url` and no `type` is therefore a configuration error, and Claude Code skips that server. Ravi fixes it by adding `"type": "http"` next to the `url`. HTTP is the recommended option for remote servers, and the message also names `"sse"` and `"ws"` as possible values.